**Q: If it's a toss-up between a small markup and a bigger rewrite, /vendor-ai-review goes small, correct?**

Correct. The rule in the `/vendor-ai-review` skill, part of the ai-governance-legal plugin in Anthropic's claude-for-legal repository, is "When in doubt, smaller." The skill's reasoning turns on how the client reads the work. A client who receives a surgical redline, one that changes only the words or phrases that need changing, trusts that the reviewer read carefully. A client who receives a wholesale replacement wonders whether the reviewer read the contract at all. Claude is therefore told to resolve a close call in favor of the narrower edit.